**Camel case or snake case for max tokens? I keep mixing it up between Claude SDKs.**

It depends on the language, and so does the syntax. For a Messages API request, with the value 1000 that the Claude API quickstarts use, the four forms are:

| SDK | Form | Kind |
|---|---|---|
| Java | `.maxTokens(1000)` | builder method |
| PHP | `maxTokens: 1000` | named argument |
| Ruby | `max_tokens: 1000` | keyword |
| Rust | `.max_tokens(1000)` | builder method |

Java and PHP share the camel-case name, while Ruby and Rust share the snake-case one. The syntax pairs up differently: Java and Rust chain the method onto `MessageCreateParams.builder()` and `MessageCreateParams::builder()` respectively, whereas PHP and Ruby pass the setting straight into the `create` call.